**Q: Our security scanner keeps flagging things that don't matter for our setup. Can the Claude Code Security Reviewer GitHub Action be told what to ignore?**

Yes. The Claude Code Security Reviewer Action, from the repository anthropics/claude-code-security-review, accepts an input named `false-positive-filtering-instructions`. A false positive is a reported finding that is not a real vulnerability, and this input lets you supply your own criteria for filtering such findings out. The action's documentation gives the reason for the option: every organization has unique security requirements, technology stacks and threat models, so the built-in exclusions may not fit yours. With the input, you tailor the security analysis to your own environment and requirements. The repository's README also recommends using the Claude Security plugin's GitHub Action instead of this action.